Testing only the requests that a Skill was built for leaves out two required kinds of case. The set also needs requests where the Skill should stay inactive and ambiguous edge cases, next to those where it should trigger. Enterprises deploying Agent Skills for Claude should require authors to hand in 3–5 representative queries per Skill spanning all three kinds. That submission is the Skill's evaluation suite.